Whether a custom skill can pull in a Python or JavaScript package depends on where the skill runs. In Claude, and in Claude Code where skills are in beta, packages from the standard repositories (Python's PyPI and JavaScript's npm) can be installed as the skill loads. Through the API, no such runtime installation is possible, so a skill's code can rely only on what the container already has installed. That restriction applies to API Skills, available in beta to API users through the code execution tool.